Ingrid handles purchasing for a nonprofit, and she dislikes prices that arrive without explanation. Before her team pays for human reviews, she wants to see how each price is built, how urgency affects it and what minimum the people answering are paid.

Countersignatory, an exchange plugin in the Claude marketplace where software buys human judgments, exposes this through the `countersignatory_spot_index` tool. It shows the going rate for every market, together with the urgency multipliers and the derivation of each price. It also shows the published wage floor for responders, the humans who answer orders: $0.25 net per active minute. Ingrid can use that one tool to compare markets and trace how each price was reached.